Before letting a photo-renaming agent run shell commands, a developer wants evidence of where those commands execute. He runs self-hosted Claude Managed Agents with the Docker Compose development stack, whose workers run each session in a sandbox container of its own.

One chat message gives him that evidence. He connects with `ant beta:sessions connect "$SESSION_ID"` to a session whose agent has the built-in tools, and sends:

```text
Run `hostname` with the bash tool and tell me the output.
```

On the Compose stack the answer begins with `cma-sandbox-`. That value is the name of the sandbox container that ran the command, which confirms the tool call happened in a sandbox and not on his machine. The containers still live on the Docker host, so that machine should hold nothing he needs to protect.